Customer-managed encryption keys (CMEK) come with two consequences when attached to a Claude Platform workspace. Attaching the key turns off some features, and the attachment is permanent. Teams setting up Enterprise Frontier Safeguards (EFS, in beta), or adding a key to a workspace on Anthropic-managed storage, should check which features are turned off before they attach it.